Why do experienced claims staff spend so much of the day reading and retyping? An operations analyst asked to explain this to her finance team can draw on Anthropic's case study on DXC Technology. It says insurance submissions and claims arrive by email, fax, paper and phone, and they require manual rekeying or optical character recognition (OCR). The industry sits on four exabytes of data, yet Bill Pieroni, DXC's Global AI, Strategy & Growth Executive, estimates that less than 15% of it is usable. Before Claude, according to the case study, making sense of those documents took at least 40 to 50% of expert time in claims operations. Pieroni described the effect this way: "Backlogs for claims ran days, exceptions waited, errors compounded."